If a conversation with Claude needs to survive after your process exits, save the messages yourself. The SDK component that builds threaded requests for you remembers the complete history only in memory, for the lifetime of its object, and persists it to no other place. That component is the thread helper for the beta message threads feature of the Claude Messages API, obtained in Python through `client.beta.messages.thread(...)`.